A finance director wants department heads to follow spending on her Claude dashboard, but none of them have ledger logins. Live sharing, a beta feature, covers this case. Her organization has to allow it, and she has to turn it on.

With live sharing on, everyone who can open the dashboard sees results from her connection, even without access to the ledger, and that includes people who get access later. The exposure goes beyond the visible charts. Viewers can see everything a shared query returns, including data that isn't on the page. They can also change a query's parameters, and the query still runs with her access. Before turning on live sharing, she should check each chart's query to see what it returns.